Someone standing in the rain beside a shared bicycle that will not unlock opens the help chat and waits. The operator's bug tracker fills with tickets saying "assistant is slow," and the developer, who built the chat on the Claude API, needs to know what can be changed.

The tickets describe latency, the time it takes the model to process a prompt and generate an output. Several factors influence it, including the size of the model, the complexity of the prompt, and the underlying infrastructure supporting the model and the point of interaction.

Three approaches reduce the wait:

1. Choose a faster model, such as Claude Haiku 5.5 (`claude-haiku-5-5`).
2. Trim tokens in both the prompt and the expected output.
3. Stream responses, so that the rider sees text before the full output is complete.

These are best tried after the prompt already works well without constraints.